Before a quarterly conversation with the finance team, a deputy general counsel at a software company needs rough totals for litigation exposure and a sense of how far along the cases are.

The `/portfolio-status` rollup, from the litigation-legal plugin in Anthropic's claude-for-legal repository, supplies both. Its materiality table counts matters in four categories: Reserved, Disclosed, Monitored and None. A "Total exposure (midpoint)" dollar figure appears only for Reserved and Disclosed; the other two rows show a dash in that column.

She should treat those totals with care. The skill says it does not "Pretend precision it doesn't have," and adds: "Exposure midpoints are rough and should be labeled so." Anything she passes to finance keeps that label.

A second table sorts matters by stage: pleadings, discovery, dispositive motions, trial prep, settlement and appeal.